The database administrator who looks after a bank's accounting systems is asked to let an AI agent query them. Before agreeing, he wants to know which part of the agent gets the connection, whether it can change anything there, and whether it also opens outside mail.

In the GL Reconciler managed-agent template, in Anthropic's anthropics/financial-services repository, the connections belong to the orchestrator, the tier that coordinates the workers. It connects to the general ledger MCP and the subledger MCP, and both are read-only. Its tools are `Read`, `Grep`, `Glob` and `Agent`, with no `Write` or `Edit` among them. The orchestrator does not touch untrusted documents such as counterparty or custodian statements. That work goes to the `reader`, which has no connectors.